Aisha holds the Owner role on her mentoring nonprofit's Claude account and has a pile of anonymous survey answers about how staff use AI. Claude Academy's nonprofit tutorial has her paste them into the organization's account and ask Claude to draft two policy sections in staff's own words: decision 2 (the encouraged, ask-first and not-permitted lists) and decision 5 (tools and connectors). Her prompt adds fixed rules:

```
no client health or disability records; human review before anything external; no impersonation; no personal AI accounts for work
```

As an Owner working in the account she governs, she may do this before the policy is signed. Staff recognize and follow a policy more easily when it uses their language. Aisha reviews Claude's draft with the policy's signer before any of it goes in.